The `auth` object of a `wag` credential configures workload authorization grants (WAG), a by-request Claude Managed Agents beta on the Claude API. It sets `type` to `wag` and `mcp_server_url` to the server's `https` URL as declared on the agent. Two fields are optional, `scope` and `aud_tenant`, and the MCP server's documentation tells you which of them to set.

```json
{
  "type": "wag",
  "mcp_server_url": "https://mcp.example.com/mcp",
  "scope": "tickets:read"
}
```

The fields are immutable. Changing one requires replacing the credential.